Account managers at a voice-agent hosting service want a page listing every client that Anthropic has currently restricted or banned. The developer's first attempt guesses from error logs, which mixes in unrelated failures.

The service already uses user profiles, which tell Anthropic which end customer each Claude API request is for and are managed through the `/v1/user_profiles` endpoints. Those profiles hold the answer. On October 21, 2026, the day after user profiles launched, Anthropic added two fields to them, `enforcement_status` and `enforcement_actions`. They show whether Anthropic has restricted or banned that end customer.

Reading each profile one at a time isn't necessary for the page. Anthropic also added the `enforcement_status[]` filter to the list of profiles, and listing with that filter finds the profiles that have an open restriction or ban.